**`owner.type` of `user`**

A plugin whose `owner.type` is `user` lives in one member's personal marketplace, a plugin container belonging to that member. Through the Claude Enterprise Plugins API you can read its details and download its files. Deleting it works if its marketplace is `manual` (filled by uploads). Uploading a version or choosing the served version, the one members receive, returns `403`. The plugin's shares say who can use it. Only the owning member manages those shares and picks the served version, and they do both in claude.ai.